**Server's back on self-hosted Claude Managed Agents 0.17 and now environment and skill requests are refused. The clients haven't changed. What did we miss?**

Check the betas that the clients send. A 0.17 or earlier release refuses the `self-hosted-2026-12-01` beta on environment and skill requests, so a rollback to such a release includes having clients stop sending it. Look for a header like this one and drop that value:

```bash
-H "anthropic-beta: managed-agents-2026-04-01,self-hosted-2026-12-01"
```

In setting up workload authorization grants (beta) for an agent, only the request that adds a `wag` credential to a vault needs `self-hosted-2026-12-01`. Release 0.17 and earlier lack grants altogether.